To fill in the organization ID when writing an AWS KMS key policy for Claude's customer-managed encryption keys (CMEK), a user has two places to look. Someone signed in to claude.ai opens **Organization settings** and then **Organization and access**. Someone in the Claude Console goes to Organization (https://platform.claude.com/settings/organization). The value to copy is the UUID, leaving out any `org_` prefix.